**Server errors during a fallback attempt**

Server-side fallback, a Claude API beta that hands a refused request to another model, doesn't hide a server error that occurs once the fallback model's attempt is under way. The API returns that error in the same way as it would for a request sent directly to a model. This differs from the fallback model's 429 or 529 error, which isn't returned: there the caller receives the previous model's refusal.